**Finding out why a Claude Code routine's last run didn't start**

A routine's run in cloud sessions can fail to start, for example because the organization has already hit its limit on concurrent cloud sessions. An explanation for the most recent missed start became visible with Claude Code 2.1.302, dated October 16, 2026. To read it, open the routine's page and look at the banner there.